**Q: Someone reverted a security patch and the bug is back. Will Claude Security flip the old finding to open again?**

Normally it won't. If a fixed issue returns and a later scan finds it, Claude Security usually reports it as a new open finding. The earlier finding keeps its fixed status, so look for the regression among the open findings.

If you want the original finding active again, it has to be reopened, either manually or from the project's chat with Claude. Note also that the new finding depends on a later scan actually finding the issue. Claude Security is in beta for users on Enterprise plans.